**Q: What's the message sequence if my app fakes a file read on Claude's behalf?**

This technique suits a file your user wouldn't expect Claude to trust, such as a `CLAUDE.md` that others can edit. Its text belongs only in a `tool_result` block. When the file is loaded or changes, build the Claude API `messages` in this order:

1. Wait until the next user message is in place.
2. Append an `assistant` message with a `tool_use` block, which is the call your code writes for Claude.
3. Append a `user` message whose `tool_result` block holds the file's text.

There is a second route. Tell Claude to read the file with a tool and let it make the call. In that case the instruction must not include the file's text.